**Q: How does Anthropic's CI team use Claude for rollouts?**

Sachin Malhotra explained on August 18, 2026 that most deployments on Anthropic's Continuous Integration team happen behind a feature flag. He created an agent in Claude Code, separate from the Claude Tag on-call agent, that runs with his own permissions and is capable of progressive deployment behind each of those flags. In the first stage of the rollout process, Claude usually manages canary traffic, monitors for issues and automatically ramps a given feature flag up or down.